Read tool results for PDFs changed shape in version 0.3.243 of the Claude Agent SDK for TypeScript. The `document` block moved inside the `tool_result` content, and so did the page `image` blocks produced by `pages` reads. Before the change, this content arrived as a separate `user` message after the `tool_result`. Code that extracts PDF content from the message stream has to look in the location that matches its SDK version.